**Q: Is there a simple rule for predicting cache reuse when a Claude prompt has several cached sections? I don't want to memorize a table.**

Find the first cached segment that changed. Everything ahead of it remains valid, while that segment and every later one are invalidated. A segment here is the content closed off by a `cache_control` breakpoint in a Messages API request.

Take the order tools, instructions, RAG (retrieved) documents, conversation. Replacing the documents changes the third segment, so two survive: tools and instructions. Changing only the conversation touches the fourth, so three survive: tools, instructions and documents.

One warning applies to mid-conversation edits. On models with preserved thinking, editing earlier content can return a 400 error when the request sends thinking blocks back, so put such changes in a new message.